Once a Java job has finished with a PDF it stored in the Claude Files API, it can remove the file by passing the ID to `client.files().delete(fileId)`. Checking a stored file's metadata is a job for `client.files().retrieveMetadata(fileId)`, and downloading a file is handled by `client.files().download(fileId)`. Each expects a `String`. The Claude Java SDK supports these calls with no beta header from version 2.56.0.

```java
FileMetadata meta = client.files().upload(
    FileUploadParams.builder()
        .file(Paths.get("/path/to/doc.pdf"))
        .build());

client.files().retrieveMetadata(meta.id());
client.files().delete(meta.id());
```